**Q: I have a handful of file IDs and want just those back from the Claude Files API list call. Also, how does paging work now?**

Both features belong to the current response format, which applied from August 19, 2026, to requests sent without the `files-api-2025-04-14` beta header on the Claude API. When listing files, the `ids[]` filter narrows results to the IDs you give, and pagination uses `page` and `next_page`.

The same format brought file expiration. You set `expires_in_seconds` when uploading, and file objects report `expires_at`.

If your `/v1/files` requests still carry the beta header, they return the previous response format, so remove the header to get this behavior.